**A hook printed an allow, but the tool call was blocked**

An allow printed by a Claude Code hook script is not honored if the script goes on to start a background process that still has unredirected stdout and stderr. The tool call gets blocked instead. Printing the decision first is the correct order, so the missing piece is the redirect, for example `>/dev/null 2>&1 &` at the end of the background command. You can recognize this case by the hook error, which includes `stdio went quiet` and `refusing to honor the suspect capture`.